**`httpx2` in the Linked billing Python refresh sample**

`httpx2` is the HTTP library that Anthropic's Python sample uses to refresh a customer's OAuth tokens in Claude Platform Linked billing (Claude Platform OAuth beta). It comes with the Anthropic SDK. The sample passes `httpx2.Timeout(10, connect=2)`, which allows 2 seconds to connect to `auth.claude.com` and 10 seconds to read an answer. No automatic retries are layered on the call, because a late retry ends the customer's link. In the code, `request` is the dictionary that holds the refresh request's JSON body.

```python
import httpx2  # comes with the Anthropic SDK

TOKEN_URL = "https://auth.claude.com/v1/oauth/token"
REQUEST_TIMEOUT = httpx2.Timeout(10, connect=2)

# Don't add retries: a late retry ends the customer's link.
response = httpx2.post(TOKEN_URL, json=request, timeout=REQUEST_TIMEOUT)
```